A bookkeeping app's agent uses a skill that another team maintains on GitHub. That team pushed improvements last week, yet repeated syncs leave the agent on the old copy. The developer considers copying the directory into her own repository by hand.

The behavior is by design. With `ant apply`, the `ant` CLI command (version 1.30.0 or later) that creates and updates Claude API resources from files, a skill reference can be a URL of the form `https://github.com/<owner>/<repo>/tree/<branch>/<dir>`. The command downloads and uploads that directory, then stays pinned to the commit recorded in the lockfile, `claude-lock.json`.

To pick up the newer commit, she passes `--upgrade`, which re-resolves skills referenced by GitHub URL:

```bash
ant apply --upgrade
```

A private repository needs `GITHUB_TOKEN` set. She then commits the updated `claude-lock.json` as usual.